**Allowing or blocking hosts for Claude Tag sessions**

To permit or stop requests from Claude Tag sessions, an organization adds a rule to a Bundle, and it affects the sessions able to use that Bundle. The rule has gaps when the environment is Anthropic-hosted: Claude's fetch tool, GitHub API requests and Git operations on GitHub fall outside it. Such a rule is a Bundle Domain, added in the beta API with Create Bundle Domain:

```
POST /v1/organizations/claude_tag/bundles/{bundle_id}/domains
```

A `GET` there, List Bundle Domains, returns the allowed and blocked hosts with the latest `created_at` first.